A launch that reaches the legal team two days before its ship date, with no legal review done, catches product counsel by surprise. To prevent that, Anthropic's claude-for-legal repository on GitHub includes an agent that watches the company's Jira or Linear launch tracker and flags upcoming launches likely to need legal review. That agent is called launch-watcher. It is part of the Product Counsel Plugin, and its definition is the file `product-legal/agents/launch-watcher.md`.